A help-desk bot for a bicycle shop starts returning 400 errors with `compaction_block_misplaced` after long chats. Its code appended Claude's summary to the end of the transcript, the way it does with any reply.

The summary comes from on-demand compaction, a Claude API beta (header `compact-2026-09-04`) that returns a signed `compaction` block standing in for earlier messages. That block has to open the `messages` array, and any summarized message left ahead of it triggers this error. Two placements are valid: an `assistant` message of its own in first position, or the first content block of the first message, whether that message is `user` or `assistant`.

After removing the summarized messages, the bot's `messages` looks like this, with block values shortened:

```json
[
  {"role": "assistant", "content": [
    {"type": "compaction", "content": "Summary of the conversation: ...", "signature": "EuYBCkQY..."}
  ]},
  {"role": "user", "content": "Is that tire in stock?"}
]
```